Older code that builds Claude requests can see some of them rejected once it runs on a current SDK. The cause is the API version that the SDK sends: the newest major SDK versions send `2026-10-21`, which refuses some requests that older code produces. Installing the latest release of each SDK is still the guidance for the beta clients of Claude Models on Google Cloud (Anthropic managed), the Anthropic-operated Claude API reached through a Google Cloud project.